To show partial answers sooner, a backend engineer at a recipe site planned to split each question into several separate calls to Claude on Vertex AI, one for the ingredients, one for the steps and one for the tips. Response streaming delivers partial output without that workaround. With streaming enabled, Claude immediately sends back an initial response indicating that it has received the request and is starting to generate text. A series of events follows, each containing a small piece of the overall response. All of these events are part of a single request to Claude, so the engineer makes one call and handles the pieces as they arrive. In the Python SDK, she adds `stream=True` to `client.messages.create`, loops over the returned events, and forwards the text to her client application.